Next weekend a city bus operator hosts a hackathon, and participants will use the same Claude API organization that powers its rider help line. The organizer's plan is to ask everyone politely not to run large loops.

Workspace limits enforce the request. Each workspace in an organization can get its own spend limit, which bounds cost, and its own rate limits, which bound usage over time. Putting the hackathon in a separate workspace with low values protects the help line from overuse. These settings only lower what a workspace may use; they can't raise the organization's limits.

Availability depends on the platform. On Claude Platform on AWS, per-workspace rate limit configuration isn't available. Spend limits aren't available for the default workspace on Claude Platform on AWS or on Claude Models on Google Cloud (Anthropic managed).